**Q: Can Claude work with the software my team already uses, or does it only see what I type into the chat?**

Claude can work with outside software. According to Anthropic's Claude product overview page, Claude connects with many tools, databases and applications through connectors, the links between Claude and other services, so that it can do more relevant work. The example tasks on that page show Claude reading messages in Slack, opening files in Google Drive and pulling metrics from Google BigQuery. The overview says "many" services rather than all of them, so a particular app may or may not be covered. To find out whether the service you want is available, Anthropic directs you to the Connectors page.